Four hundred leaders and consultants were building apps in under an hour during one training session, according to a customer Q&A published by Anthropic. The whole group was trained together in roughly an hour. The firm that ran the session was PwC, the global audit, tax and consulting firm, and the tool that its people were learning was Claude Code.